Suppose payments engineers in a Claude Enterprise organization should have less connector access than a broad Engineering group provides. Leaving them in Engineering defeats the restriction, since a member's permissions are the union of all their groups' roles and a narrower role can't subtract anything. The boundary holds when they are kept out of Engineering and placed in a dedicated group, such as `payments-eng`, with a role of its own.